# Decision guide: choices to settle before launching a Claude Managed Agents team

The questions below apply to a multiagent setup, in which a coordinator agent delegates to child agents, in the Managed Agents beta (`managed-agents-2026-04-01`). Examples use the Anthropic Python SDK, where `initial_events` needs `anthropic>=0.118.0`.

**Should this child reach the web?** If a role should rely only on material from the coordinator, such as a lesson writer building on a researcher's vetted findings, keep the toolset and disable the two web tools when calling `client.beta.agents.create`:

```python
tools=[
    {
        "type": "agent_toolset_20260401",
        "configs": [
            {"name": "web_search", "enabled": False},
            {"name": "web_fetch", "enabled": False},
        ],
    }
]
```

**Will a child agent change after the coordinator exists?** The `multiagent` roster, the coordinator's list of child ids, fixes each child at whichever version was current when the coordinator was created. Account for that pin before updating a child.

**Does the output need grading?** To have the work assessed against a rubric from the beginning, include a `user.define_outcome` event in `initial_events`, the list of events that `sessions.create` uses to seed a session. The rubric is mandatory, and a single create call allows just one outcome event.

**How much can be sent at creation?** The limit is 50 events, drawn from two types, `user.message` and `user.define_outcome`. They are handled in list order, so arrange them in the sequence the agent should receive them.

**What happens if one seeded event is invalid?** The whole create fails. Validation is all-or-nothing, so a single bad event leaves you with no session. Correct that event and send the create request again.